The `anthropic-workspace-id` header names the workspace that a Claude API request should use. It is optional for a Developer API key scoped to one workspace, meaning a key that works only in that workspace. Requests made with such a key can omit the header entirely. If a request does include it, the value must be the ID of the key's own workspace.